A veterinary clinic's developer has a script that scores her Claude-powered appointment triage bot, and the team wants to trust its number before switching prompts. She isn't sure what would make the score misleading.

An eval (input examples, a way to run the app on each, and a way to grade each output) for a Claude app should satisfy a health checklist with five areas: task design, harness design, metrics hygiene, grader design, and whether the eval can detect the change being tested.

Because her eval already exists, the checklist serves as the verification to run on it. It has two other uses. During a new build, each item is a construction requirement that the runner, grader and case set meet by default. Before the first full paid pass, it is run once more against what was built.